**I'm new to all this. What is an AI agent, in plain terms?**

Anthropic's guide "Building Effective AI Agents" suggests thinking of an AI agent as "a smart digital assistant" that can work independently to solve complex business problems. It does so by using tools that connect to an organization's real systems. The guide also gives a more technical description: at its core, an agent is a sophisticated evolution of large language models, one that can autonomously direct its own processes and tool usage to accomplish complex tasks. Both descriptions share two ingredients, which are independent operation and the use of tools.